# Troubleshooting: An MCP Tool Call Has Gone Quiet

**Symptom.** A host application sends a long-running tool call to a Model Context Protocol (MCP) server. Progress notifications arrive for a while and then stop, and no response follows.

**Cause of the uncertainty.** SEP-1686, the MCP Tasks proposal created 2025-10-20, described this case. Once progress notifications stop, the client cannot tell whether the server is doing expensive work or the request was lost.

**Remedies that the proposal found incomplete:**

- *Transport-level retries.* A retry can confirm that the connection is alive, but it cannot say whether this specific request is still executing. Proposals #1335, #1442 and #1597 covered connection resilience, request retry semantics and stream management for the sHTTP transport. SEP-1686 called them valuable for the scaling and reliability of long requests, yet insufficient alone.
- *An annotation marking the request as slow.* The host needs to know a request's execution pattern to decide whether to block, show a spinner or let the user continue working. An annotation could warn that a request may take a long time, but it offers no way to check status or collect the result later.
- *A subscription to a status resource.* Resource subscriptions are push-based, so the client again waits for a notification. It cannot proactively and deterministically check that work is progressing, and that check was the proposal's original intent.

**What the proposal introduced.** SEP-1686 added the task primitive and a task ID, which let a client poll with `tasks/get` and query results for a server-defined duration after completion.

**Version caution.** The SEP is a Final historical record of the experimental tasks feature in the `2025-11-25` specification. The draft specification moves tasks to the `io.modelcontextprotocol/tasks` extension (SEP-2663), and the current specification governs implementations.